To skip the approval prompt for every version of an MCP server's skills in Claude Code, put a rule in `allow`, in either user settings or managed settings. Only some servers qualify: managed servers, and servers you added at user or local scope. Connectors, servers from `.mcp.json`, and plugin servers are not covered. For a qualifying server named `docs`, Claude Code v2.1.331 or later accepts this rule:

```text
Skill(mcp__docs__*)
```

Because a server can alter its skills whenever it likes, add only servers you trust.